Suppose an application edits its `system` prompt, alters `tools` or rewrites an old message between two Claude API requests while still sending later thinking blocks. On a model with preserved thinking, such as Claude Sonnet 5.6, a 400 error can come back, because those blocks are tied to the content before them. The message `The block is bound to a different conversation` belongs to this feature. Only adding to the history avoids such changes. The test that the edited request fails is named the prefix check.